**Q: If Claude Fable 5.2 is the most capable model I can get, why does everyone keep telling me to build on Opus?**

You are right that Claude Fable 5.2 is Anthropic's most capable model open to all customers. Even so, most workloads start with Claude Opus 5.6, which is built for long-running agentic coding and knowledge work. The capability-first approach, meant for complex tasks where intelligence matters most, also begins by implementing with Opus 5.6.

In that approach, Fable 5.2 is the escalation. You optimize your prompts for Opus 5.6 and evaluate the results. If your evals at the `xhigh` or `max` levels of the effort parameter, which trades intelligence for speed and cost, still fall short on demanding reasoning or long-horizon agentic work, you move to Fable 5.2.